A cap or a permission for a shopping or merchant agent needs a home outside the prompt. Two places qualify in the anthropics/commerce-agents design: the executor, which runs every tool call, and the backend, the class a deployment implements to connect its systems. Relying on prompt wording alone for such a limit is one of the practices ruled out by commerce-architecture, a skill in the commerce-builder plugin for Claude Code.